During a three-day online sale, an auction house wants nobody on the operations team touching the notification endpoints of its cataloguing agent. The draft policy forbids adding, editing and removing endpoints, and a reviewer asks whether someone could still replace the secret used for signing.

They could. On Claude Platform on AWS, `POST /v1/webhooks/{id}/regenerate_signing_secret` is authorized by its own AWS IAM action, `RotateWebhookSecret`, and denying create, update and delete leaves it open. Blocking every write route under `/v1/webhooks` takes a deny on four actions:

```text
aws-external-anthropic:CreateWebhook
aws-external-anthropic:UpdateWebhook
aws-external-anthropic:DeleteWebhook
aws-external-anthropic:RotateWebhookSecret
```

Writing the first three as `Create*`, `Update*` and `Delete*` wildcards does not help with the fourth, since `RotateWebhookSecret` matches none of those patterns.